The `version` field of an `agent` entry in `multiagent.multiagent_20261001.subagents.enabled.predefined_agents` can be made to follow new versions of the referenced agent. In the Anthropic Terraform provider's `anthropic_beta_agent` resource, which manages a Claude Managed Agents agent, this is done by setting the field to the referenced agent's own read-only `version` attribute. The example does so for `researcher`, another `anthropic_beta_agent` resource in the configuration.

```terraform
predefined_agents = [
  {
    agent = {
      id      = anthropic_beta_agent.researcher.id
      version = anthropic_beta_agent.researcher.version
    }
  },
]
```